**Finding the error code after a failed invite deletion**

To check whether a failed attempt to delete a pending organization invite with the Claude API hit an endpoint-specific error such as `sandbox_egress_restricted` (HTTP 403), look in the response body. Inside the `error` object is `details`, and inside that is `error_code`. For the beta Delete Invite endpoint, the full path to the code is therefore `error.details.error_code`.